On the train, a real estate agent finds four listings on her phone and wants the Cowork task running on her office computer to compare them. Nobody is at the desk to click an approval.

She can send the addresses from her phone. In **Manual** mode, Claude fetches without asking all the links in the text of a message sent from another device, whether a phone or the web, to a task on that computer.

If Claude runs its own web search for the comparison, it also fetches the pages it found without asking, but only in some tasks, so she shouldn't count on that everywhere.

These rules describe the latest Claude Desktop version. Earlier versions and cloud tasks can differ, and they don't apply when an organization deploys Claude Desktop with its own model provider.